A sales team that runs its mail and meetings in Outlook connects Microsoft 365 to give Claude access to email and calendar. Whatever the mail system, those two come first when setting Claude up for sales, and the CRM is connected after them. These links are called connectors, and they let Claude search each app and take actions in it. The whole setup takes a few minutes.